Shanthi runs the platform team at a logistics company. A colleague registered a place for the organization's traces to be sent, and she wants her infrastructure code to look up that setup without taking it over.

The Anthropic Terraform provider, installed from `anthropics/anthropic` and currently in public beta, has a data source for this: `anthropic_beta_telemetry_destination`. A data source reads an existing object. This one reads an OpenTelemetry destination, which has four parts: an OTLP/HTTP endpoint, the request headers sent with every delivery to it, what the exported spans contain, and which workspaces it covers.

```hcl
data "anthropic_beta_telemetry_destination" "main" {
  destination_id = "tdst_..."
}
```

Because the provider is beta pre-release software, Anthropic warns that breaking changes may require updates to her configuration.